**Spotting organization-blocked MCP tools in Claude Code**

A warning icon beside an MCP tool in Claude Code indicates that your organization blocked that tool. The marker arrived on September 25, 2026, with release 2.1.283, which also made long tool lists easier to browse by fitting more entries on screen and accepting page-key and mouse scrolling. All of these changes applied to the tool list inside the `/mcp` command.